The destinations of a self-hosted Claude Managed Agents server are limited to a fixed list of types. Four of them concern basic operation. Two are the inference provider, which answers model calls, and the server's database. The third is the services that issue the server's credential for model calls, which applies if the credential comes from a service. The fourth is a cloud provider's service for listing models, which applies if the inference provider lists its models on a separate service.